**We sent the `thinking-binding-controls-2026-08-01` beta header in production for a week, nothing was dropped, and quality held. So enforcement is free for us?**

That run didn't test enforcement. When you send only the beta header to the Claude API and the request gets no error, a failed prefix check (the test that the conversation before a replayed thinking block is unchanged) is recorded as `thinking_mismatch_allowed`, and no block is dropped. The mode is useful for finding where production code edits history, but quality held in a run where no reasoning was removed.

To measure the cost, also set `prefix_mismatch_behavior` under `thinking.block_binding`. The value `"drop_block"` is the one to measure with, since it actually removes the failing blocks while requests keep succeeding.